Why would `2001:db8::/48` land between `198.51.100.0/24` and `203.0.113.0/24` when it was sent last? The ranges in the response to an IP allowlist write are ordered as text, not by their position in the request. That response also carries the version of the newly saved list. Partial saves don't happen, since a request is stored whole or not at all, and every range must follow the allowlist's entry format. These are properties of the Claude Admin API's beta write endpoint, `POST /v1/organizations/ip_allowlist`.